**Two failures from one leftover tool runner setting in TypeScript**

The same old line of tool runner configuration fails differently depending on the Claude TypeScript SDK release:

```typescript
const runner = client.beta.messages.toolRunner({
  // ...
  compactionControl: { enabled: true, contextTokenThreshold: 100_000 }
});
```

In v0.129.0 the setting stopped working and caused an `AnthropicError` to be thrown. On the release for API version `2026-10-21`, TypeScript reports an unknown property, since the runner's parameters type does not list it. The cause in both cases is `compactionControl`, the client-side compaction option, which is removed together with the module `@anthropic-ai/sdk/lib/tools/CompactionControl`.